**Do credential rule events in Claude Tag need their own parser?**

*I wrote Activity Feed parsing for Claude Tag domain entries. I assumed that rule events from Bundle credentials use a different schema, so I'm about to write a second parser. Is that right?*

No, the fields match. A Bundle credential's rule events have the same fields as a domain entry's: `hosts`, `ports`, `methods`, `hosts_truncated`, `ports_truncated`, `path_pattern_count` and `action`.

A proxy rule, in the feed's terms, is either a domain entry or the hosts and paths that get a Bundle credential. Adding a credential records `ccr_agent_proxy_rule_created`, and changing its hosts or paths records `ccr_agent_proxy_rule_updated`. The credential events, such as `ccr_agent_proxy_credential_updated` with its `updated_fields` list, are separate event types. The Claude Tag API is a beta feature limited to Claude Enterprise organizations.